**`sendChatbot` in the Zoom Chatbot API**

`sendChatbot` is the operation ID, meaning the identifier of one endpoint operation, for sending chatbot messages in the Zoom Chatbot API. The rest-api reference `chatbot.md` in the partner-built Zoom plugin for Claude, found in Anthropic's `knowledge-work-plugins` repository, lists it under the "Chatbot Messages" tag with the summary "Send Chatbot messages". It uses the POST method, and its path has no placeholders:

```
POST /im/chat/messages
```